**`user.interrupt` with `session_thread_id`: when archiving requires it**

`user.interrupt`, sent with a `session_thread_id`, stops one specific thread in Claude Managed Agents (beta). It is the required first step for archiving a thread that is running, because only `idle` threads can be archived. The step is unnecessary for a thread waiting on `requires_action`, which counts as idle. In the Python SDK, the sequence for a running thread is:

```python
client.beta.sessions.events.send(
    session.id,
    events=[{"type": "user.interrupt", "session_thread_id": thread.id}],
)
archived = client.beta.sessions.threads.archive(thread.id, session_id=session.id)
```